A federation issuer is an OIDC identity provider that an organization has registered with Claude Platform through the Admin API. Once registered, the provider's tokens may assert workload identity for that organization as part of Workload Identity Federation. Each federation issuer has an ID that starts with `fdis_`. The federation-issuer endpoints require an access token with the `org:admin` scope; a Console Admin API key, a personal key or a service account key isn't accepted.